**Two engineers plan status messages for a data pipeline agent**

Priya and Tom are building an agent on the Claude Messages API. Its export and validation jobs run as async tools: each call gets an immediate `tool_result` with `status: "running"`, and Claude calls the `wait` tool when it has nothing more to do or say until a result comes.

**Tom:** In one run, the response had an empty `thinking` block and then a `wait` call. I expected a sentence about the finished export.

**Priya:** On some models, text that Claude writes before a tool call, `wait` included, can be returned as a `thinking` block. With `thinking.display` at its default on those models, the block has no content.

**Tom:** The dashboard needs those reports. Should I add a tool that sends the user a message once the first job starts?

**Priya:** Add it, but earlier. It goes in `tools` on the first request, just as the wait tool does. Then the system prompt tells Claude to use it for a report on one call while it waits for another.

**Tom:** And for the closing summary, after both jobs finish?

**Priya:** The system prompt covers that too: when no call is running, Claude should reply in ordinary text.

**Tom:** With that tool, and Anthropic's recommended text in our answers to `wait` calls, can the dashboard assume every report shows up?

**Priya:** No. Both measures make it more likely that we get Claude's reply or report, but Claude can still write text and then call `wait`.

**Tom:** We also want to try Claude Fable 5.

**Priya:** Expect less from the recommended wait-answer text there. It helps less on Claude Fable 5 than on the other models.